**Triggering a Zoom Video SDK call from a background thread on Linux**

A background thread cannot call the Zoom Video SDK directly on Linux, so the work has to be scheduled onto the GLib main loop with `g_idle_add()`. The partner-built Zoom plugin in Anthropic's knowledge-work-plugins repository demonstrates the pattern by packing what the later call needs (the SDK pointer `m_sdk` and the command string) into a heap-allocated `SendCmdContext` struct and queuing a callback with it:

```cpp
auto* ctx = new SendCmdContext{m_sdk, command};
g_idle_add(sendCommandOnMainThread, ctx);
```

Those two lines form the body of the example's `CommandHandler::SendToAllFromBackground()` method.